**Q: So I ran a plan with Anthropic's Terraform provider this morning, and one of my groups came back with null where its roles should be. Did somebody strip the roles off it, or what am I looking at?**

A `null` does not tell you that the roles were removed. In the `anthropic_rbac_groups` data source of the Anthropic Terraform provider (`anthropics/anthropic`, in public beta), `role_ids` lists the Role IDs attached to an RBAC (role-based access control) Group. When its value is `null`, role data was temporarily unavailable.

Retry the read to distinguish this case from an empty list. The two values differ: an empty list reports no attached Role IDs, while `null` leaves the question unanswered. Configuration that treats `null` as "no roles" can reach the wrong conclusion about that group.